**Q: My understanding is that in Claude Code only the main session can start sub-agents, and a sub-agent can never start another one. Is that still true?**

No, that belief is out of date. Version 2.1.172 of Claude Code let sub-agents spawn sub-agents of their own. An agent that your session launches can therefore launch another agent, and that one can launch a further agent in turn. The nesting is not unlimited, though. The 2.1.172 changelog entry reads "Sub-agents can now spawn their own sub-agents (up to 5 levels deep)", so five levels is the maximum depth that release set.